**A network error with no `AADSTS` code**

Sometimes a member's Microsoft sign-in in Claude Desktop, or a call that Claude makes to Microsoft 365, fails with a network error and shows no Entra code beginning with `AADSTS`. That pattern means the member's device has no route to the Microsoft Entra host or the Microsoft Graph host of the agency's Azure cloud. The Claude for Government Microsoft 365 connector needs both, so the administrator permits outbound HTTPS from the device to those hosts.